A business development manager wants the suggested conversation openers on her meeting brief to look different from the plain list of a company's relationships, without mixed bullet symbols.

The S&P Global plugin's tear-sheet skill (anthropics/financial-services) provides `createBulletList(items, style)` with two styles. "synthesis", the default, uses a left indent of 360 DXA (0.25") with a 180 hanging indent. "informational" uses a left indent of 180 DXA and no hanging indent.

```javascript
createBulletList(items, "synthesis");      // { left: 360, hanging: 180 }
createBulletList(items, "informational");  // { left: 180 }
```

In both styles each item becomes a paragraph that starts with a "•" text run, at size 18 (9pt) with spacing after of 60. The skill assigns "synthesis" to earnings highlights, strategic fit, integration considerations and conversation starters, and "informational" to relationship entries.